**Q: For our CI job I want only the repo's shared settings, nobody's personal ones. I also need CLAUDE.md to load. How do I set that up with the TypeScript Agent SDK?**

List just the sources you want in the `settingSources` option of `query()`. For your case that is `"project"`:

```typescript
import { query } from "@anthropic-ai/claude-agent-sdk";

const result = query({
  prompt: "Run CI checks",
  options: {
    settingSources: ["project"]
  }
});
```

This call loads `.claude/settings.json` alone and ignores user and local settings. It also meets the CLAUDE.md condition, because loading CLAUDE.md project instructions requires `"project"` to be in `settingSources`. Some inputs are read regardless of this option, so it doesn't govern every input.